**`-retention-days` in `cma-dispatcher`**

`-retention-days N` adds an age rule to the periodic sweep of `cma-dispatcher`, the process that gives each CMA session a sandbox pod on Kubernetes. With the flag set, the sweep deletes a suspended claim (the session's handle on its sandbox) once its `anthropic.com/last-active` annotation is older than N days. This comes on top of deleting claims for ended sessions. The rule touches suspended claims only, and a claim whose annotation is missing or cannot be parsed is never counted as old.